**Questions IT teams ask about Claude for M365**

*Does every employee need a Claude account to use the Office add-ins?*
No. An organization on Amazon Bedrock, Google Cloud Vertex AI, Microsoft Foundry, or an LLM gateway can deploy the add-ins for Excel, PowerPoint, Word, and Outlook without individual Claude accounts. Prompts go through the organization's infrastructure to the provider it selects, and Claude's responses come back from that provider.

*We use Azure AI Foundry. Is that covered?*
Yes. Azure AI Foundry is the former name of Microsoft Foundry.

*Is there one network allowlist for everyone?*
The add-in always needs access to specific domains, but the list varies. Organizations using the Anthropic API directly (1P) have a different set of required domains from those on a third-party platform (3P).

*Why can't our PowerPoint users search for icons?*
Icon search in Claude for PowerPoint is offered only when users sign in with a Claude account and inference goes to `api.anthropic.com`, so a third-party deployment does not have it.

*What does icon search send when it is available?*
The add-in sends the search words that Claude writes to `pivot.claude.ai`, and that host passes them to Microsoft's icon service. Those words can reflect the conversation or the presentation. Neither the user's account nor their email address is included in the request to Microsoft.

*Did a Microsoft update affect the add-in?*
Following the September and October 2026 Microsoft 365 updates on Windows, some users found their chat history and uploaded skills missing from the Claude add-in, and Anthropic was working with Microsoft on a solution.